When Claude starts heading the wrong way during a coding session in the Claude desktop app, there is no need to wait until it finishes. A user who wants to adjust course but let the current action continue types the correction and presses **Enter**; the message goes out and nothing is stopped. A user who wants the work halted right away clicks the stop button instead. These two controls are how you interrupt and steer Claude Code in the app's Code tab.